**The list of what was not tested**

The untested list is part of every report from a measured latency search on a Claude API workload, whichever way the search ended. It covers three groups: levers that were not tried, configurations (mixes of model, effort and thinking) that were not run, and combinations (sets of changes switched on together) that were not crossed. Every entry carries two pieces of information, its expected size and what it would cost to test.